An infrastructure engineer already has `ANTHROPIC_BASE_URL` set on the team's machines and wants a remote tool server reached at the same address under `/mcp`. He has seen `ANTHROPIC_API_KEY` come through blank in a header and assumes the address variable will too, so he plans to hardcode it.

The reference works in Claude Code. For a remote MCP (Model Context Protocol) server, Claude Code reads credential variables as empty in `url` and `headers`, but a provider base URL such as `ANTHROPIC_BASE_URL` still expands. This line in `.mcp.json`, the project's server configuration file, is valid:

```json
"url": "${ANTHROPIC_BASE_URL}/mcp"
```

There is one exception. If the variable's value itself embeds a credential, such as a username and password inside the URL, it does not expand this way. He should check the value on those machines before relying on the reference.